**Q: Default budget split by category in `/campaign-plan`?**

The campaign-plan skill in Anthropic's marketing plugin has a channel allocation framework with five categories. It describes this as a common starting framework, to be adjusted based on goals and historical data.

- Paid acquisition gets 30-40% of the budget, for things like search ads, social ads and display.
- Content production gets 20-30%, covering blog, video, design and ebooks.
- Events and sponsorships get 10-20%, such as conferences, webinars and meetups.
- Tools and technology get 10-15%, including analytics, automation and CRM.
- Testing and experimentation get 5-10%, for new channels, A/B tests and pilots.

Paid acquisition has the largest range, and testing and experimentation has the smallest.